**Code review: a note-saving handler for Claude tool use (Anthropic Python SDK)**

The submitted branch for handling a `save_note` call from the Claude API was compared with the Claude Cookbook's Pydantic tool use recipe (April 12, 2024). Here `message` is Claude's first response and `tool_use` is its tool call block.

```python
save_note(tool_use.input["note"], tool_use.input["author"])
response = client.messages.create(
    model=MODEL_NAME, max_tokens=4096,
    messages=[{"role": "user", "content": "Saved."}],
)
```

**Comment 1: the input is not validated.** The recipe's `process_tool_call(tool_name, tool_input)` builds the Pydantic models `Note` and `Author` first, and only then runs the tool:

```python
note = Note(
    note=tool_input["note"],
    author=Author(name=tool_input["author"]["name"], email=tool_input["author"]["email"]),
    priority=tool_input.get("priority", 3),
    is_public=tool_input.get("is_public", False),
)
save_note(note.note, note.author.model_dump(), note.priority, note.is_public)
return SaveNoteResponse(success=True, message="Note saved successfully!")
```

**Comment 2: the follow-up request loses the conversation.** The recipe sends three messages: the original user message, Claude's content as the assistant turn, and a user turn with a `tool_result`. The `SaveNoteResponse` object is converted with `str()`.

```python
messages=[
    {"role": "user", "content": user_message},
    {"role": "assistant", "content": message.content},
    {"role": "user", "content": [
        {"type": "tool_result", "tool_use_id": tool_use.id,
         "content": str(save_note_response)}
    ]},
],
```

**Comment 3: `tools` is missing.** That list holds one dictionary per tool, each with `name`, `description` and an `input_schema` made of `type`, `properties` and `required`. The recipe passes it on the first call, `client.messages.create(model=MODEL_NAME, max_tokens=4096, tools=tools, messages=messages)`, and again on the second.

**Comment 4: check the body of `save_note`.** If it was copied from the recipe, `save_note(note: str, author: dict, priority: int = 3, is_public: bool = False)` is a dummy that only prints "Note saved successfully!". A client-side tool runs in our code, so storing the note is our job and needs a real implementation.